The operations team at a parking enforcement appeals tool wants encryption key alerts to reach the security pager and storage alerts to reach the data team's channel. A developer starts writing a router that would receive everything and sort it.

Organization webhooks, a Claude API beta (header `webhooks-2026-10-07`), let each registered endpoint choose what it receives. An endpoint gets the event types listed in its `enabled_events` field, which is set when the endpoint is created or updated through the Admin API under `/v1/organizations/webhooks`. The pager's endpoint can list the key events, `external_key.failed` and `external_key.recovered`, while the data team's endpoint lists the customer-owned storage events.

Three groups are described together: user profile events (not currently delivered), encryption key events and customer-owned storage events. Other event types exist, and they appear under `enabled_events` in the API reference for creating an endpoint.